During a restart of the machines that execute its tools, a solar installer's quote-checking agent stalls on a shell command. A few minutes later it reports that action is required, and the on-call developer hunts for something to approve.

Nothing needs approval. On a self-hosted Claude Managed Agents server, tools such as `bash` are run by a worker that serves the session's environment, and such calls normally don't pause the session. If no worker takes the call for about 3 minutes, the session pauses with a `stop_reason.type` of `requires_action` until a worker returns the result.

Her code should keep the event stream open, and the turn resumes when a worker runs the call. Custom tool calls and requests to confirm a tool call are different: they use the same stop reason, and only her code can answer them.